A department head in civil engineering has five draft assignments on his desk, each involving AI, and no shared yardstick for judging them. He has been marking them on instinct and wants a short list of criteria that his colleagues can apply too.

Claude Academy's Teaching AI Fluency course supplies one in the lesson "Designing assignments for AI Fluency." It names three key principles for effective AI Fluency assignments: authenticity, iteration, and pedagogical transparency. He can turn each into a question for every draft. For authenticity, does the assignment mirror real-world AI collaboration? For iteration, does it build in opportunities for refinement that showcase growth? For pedagogical transparency, is it clear that the collaboration process is assessed, not just the outputs? A draft that fails one of these questions shows him which principle its author should work on.